**My recovery handler treats an interrupted Claude message as one long string and resumes from the last character. It passes my tests. Anything I'm overlooking?**

Your tests probably contain text-only replies. A Messages API message can hold multiple content blocks, including `text`, `tool_use` and `thinking`, so the last thing you received is not always something you can resume from. Tool use and thinking blocks cannot be partially recovered. Suppose a stream delivered a sentence of text, started a `tool_use` block, and then broke halfway through the tool's input JSON. Your resume point is that sentence, the most recent text block, and the half-received tool call is unusable. Track block types as content arrives. Also exclude requests with structured outputs or strict tools, whose partial output should be discarded and the request sent again.